Fable is a Claude model whose availability differs by plan. The Free plan does not offer it. Pro subscribers reach Fable through usage credits. On Max and Ultra, Fable can use 50% of weekly limits. Among the organization plans, Team allows Fable to use 50% of weekly limits on premium seats, and Enterprise includes the model in both its self-serve and sales-assisted versions. Claude's pricing page adds that usage limits apply.